**Did anyone touch the operator service account?**

Ask this first when refreshes of working customer tokens all fail alike. After the app's operator service account is changed or archived, each such refresh is rejected, and resending achieves nothing. Other setup problems give the same Linked billing error, `unauthorized_client`, yet clear up once repaired: the app lacks a default workspace, for instance, or lost `offline_access`. For those, `error_description` in the `auth.claude.com` response usually tells you what to fix before you try again. Linked billing is in the Claude Platform OAuth beta.